**The return type of a Claude Tag channel lookup**

A successful request for one Slack channel in the Claude API's beta Claude Tag endpoints yields an object describing that channel together with its settings. Those are either the settings stored on the channel or, when `include_inherited=true` is passed, the settings in effect there. Both views from Get Slack Channel (`GET /v1/organizations/claude_tag/slack_channels/{id}`) arrive in the same type, named `BetaClaudeTagSlackChannel`.